Elena, a grant writer at a nonprofit, used to link her own Claude account in Slack and chat with @Claude about drafts. Now when she mentions @Claude, the reply says that the workspace isn't set up for Claude Tag.

The per-user Claude in Slack app that she relied on, where each person connected their own Claude account, is retired. In a Slack workspace that no organization has connected to Claude Tag, people who mention or message @Claude get that reply.

Claude Tag is the current product. It gives a team one Claude identity, and an admin sets it up once for everyone. It is available on Team and Enterprise plans. To get answers from Claude in Slack again, Elena needs an admin to set up Claude Tag for the workspace.